Add a Telemetry Destination Workspace, a beta endpoint of the Claude API, has opposite effects depending on the type of list it adds to. A telemetry destination's workspace list is either an `include` list or an `exclude` list. When the list is `include`, the added workspace's spans start going to the destination. When the list is `exclude`, the added workspace's spans stop going to the destination. The request is the same in both cases, and the list type decides the outcome.